# Questions From Employees Using Claude for Work

These answers are for people whose organization has added them to a Claude for Work account, meaning an account on the Team or Enterprise plan. On these plans the organization is the data "Controller," the party in control of what its Users submit.

**Can my organization see my conversations with Claude?**
It may. The customer organization can access data that its Users submit, and it can export that data too. Conversation history is one example.

**Who decides whether I am on the team?**
Your organization does. Membership of the team is under the customer's control.

**Who sets the rules for how my submitted data is used?**
Those instructions come from your organization, which gives them to Anthropic in its role as Controller.

**Will Anthropic train its models on what I type?**
Not by default. Data shared through Anthropic's commercial products, such as Claude for Work and the Anthropic API, is not used to train Anthropic's models. There is one exception: the data can be used when the customer chooses to take part in Anthropic's Development Partner Program.

**I am not sure what I am allowed to use Claude for at work. Whom do I ask?**
Take the question to your organization's administrators. Because the customer organization maintains control over its Users' data, they are the people to consult about Claude usage policies.